Getting a Rust project ready for Claude Models on Google Cloud (Google managed) takes two commands: `cargo add anthropic --features vertex` and `cargo add tokio --features macros,rt-multi-thread`. Ruby also takes two, `bundle add anthropic` followed by `bundle add googleauth`. In PHP, a single Composer line brings in the Anthropic SDK together with the Google auth package: `composer require anthropic-ai/sdk google/auth`.